A gardener logs in to a seed-swap marketplace on a laptop in spring and again on a phone in summer. Later she asks to unlink her Claude account. The backend revokes the token saved in spring, yet the link survives.

The marketplace uses signing in with Claude (a Beta Service, subject to change) and requests the `offline_access` scope. A sign-in with that scope creates a sign-in connection between the person and the app. A token issued before the person's latest sign-in with `offline_access` doesn't end that connection, which is why the spring token had no such effect.

To end it, the backend sends a revocation request whose `token` is the connection's newest refresh token, or the access token that came with that refresh token. Either one ends the connection and all of its access and refresh tokens.